**Got a 400 creating a Managed Agents agent with a custom tool called `read`. Why?**

The name collides with a built-in tool. Claude Managed Agents (beta) places three limits on names for new custom tools, meaning the tools you define with `"type": "custom"` and run in your own code. A name can't begin with `mcp__`, it can't begin with `ant__`, and it can't be the same as a built-in agent tool's name. The built-ins are `bash`, `read`, `write`, `edit`, `glob`, `grep`, `web_fetch` and `web_search`. Breaking any of these limits makes the request fail with a 400 error. Rename the tool to something like `storage_read` and that conflict goes away.